**One message for fresh answers and finished jobs**

At a used-car marketplace, an agent launches a long price crawl and meanwhile looks up individual listings. The crawl completes during a lookup, but the developer parks its output until Claude asks to pause.

That delay is unnecessary with async tools on the Claude Messages API. A first result is the loop's initial answer to a new call, and a late result is the final `tool_result` of a call that was earlier answered as running. Whenever the loop answers calls, any late results that are ready travel in the same `user` message. Anthropic's Python sample for `claude-opus-5-6` lists first results ahead of late ones:

```python
add_response(response.content)
add_results([*first_results, *late_results])
```

`add_response` stores Claude's reply as an `assistant` message, and `add_results` stores the `tool_result` blocks as `user` content. The listing lookup's answer comes first, followed by the crawl's output under its original `tool_use_id`.